# Briefing: Custom Video in a Zoom Video SDK Session on Windows

**What the example is.** Anthropic's knowledge-work-plugins repository on GitHub carries a Zoom plugin under `partner-built/zoom-plugin`, a Claude plugin for planning, building and debugging Zoom integrations. Among its Windows Video SDK examples is "Send Raw Video", which gives C++ code for feeding custom video into a session as a virtual camera. The example names `VSDK_sendRawVideo`, in Zoom's videosdk-windows-rawdata-sample repository, as the official sample.

**What it is for.** The example lists four reasons to inject frames into a session: a virtual camera showing custom content, video filters or effects, playback of pre-recorded video, and computer-generated graphics.

**How a frame reaches participants.** Video begins at a source of the developer's choosing, which may be a file, a camera or generated imagery. It is converted to YUV420 in the I420 layout. The application's implementation of `IZoomVideoSDKVideoSource` is handed a sender object through its `onInitialize()` callback, and frames are passed to `IZoomVideoSDKVideoSender::sendVideoFrame()`. Participants then see the custom video.

**What a frame must look like.** The example sets these requirements:

| Property | Value |
|---|---|
| Format | YUV420 (I420) planar |
| Color space | YUV (not RGB) |
| Supported resolutions | 90p, 180p, 360p, 720p, 1080p |
| Frame rate | Up to 30 fps |

Planar means that brightness and color are stored as separate planes, Y, U and V. Because RGB is not the accepted color space, RGB content has to go through the conversion step before it is sent.